A table of Claude models saved in a document or a codebase is a cached copy, and it records limits and features only as they stood when it was written. Developers who need today's values should query for them instead of relying on such a table. Context window, max output tokens and feature support (structured outputs, effort, vision and thinking among them) are all available live, per model, from the Claude Models API.